**Marking variables that need assertion context**

For a symptom, a condition or an exposure, it matters whether the note says it is present, when it applies and who experienced it. Anthropic's clinical-note-extract skill (anthropics/healthcare) calls these three axes `presence`, `temporality` and `experiencer`, and the extraction worker classifies them following the file `references/assertion-classes.md`. A schema author asks for that classification by setting the optional key `finding` to `true` on the variable:

```json
"primary_dx":  { "desc": "primary diagnosis as the clinician stated it",
                 "finding": true,
                 "check": {"kind": "terminology", "via": "icd10cm"} }
```